**Q: I've been checking analyst decks for years, and my worry is a tool quietly overwriting a published projection with its own math. I assume that's what Claude does when the numbers differ?**

The pitch-deck skill in Anthropic's financial-services repository instructs otherwise. When Claude's calculations don't match the projections in the supplied materials, the skill tells it to show its calculation methodology. Claude then notes the discrepancy along with possible causes, such as a different base year or a different methodology. If the difference is material, both values are presented. The last step is to flag the issue to the user for resolution.